Public fields such as `public String plan_interest;` and `public boolean demo_requested;` on a simple class can describe Claude's JSON answer in Java. Once the Claude Java SDK has parsed that structured output, the filled object lives inside the content blocks of the `StructuredMessage<ContactInfo>`. The chain below keeps the text blocks, throws if none exists, and ends with `.text()`, which returns the `ContactInfo`.

```java
// params was built with .outputConfig(ContactInfo.class)
StructuredMessage<ContactInfo> response = client.messages().create(params);
ContactInfo contact = response.content().stream()
    .flatMap(block -> block.text().stream())
    .findFirst().orElseThrow().text();
IO.println(contact.plan_interest);
```